**Matching a listed Bedrock session to its agent and version**

Finding out which agent, and which version of it, produced a Claude Managed Agents session takes only the beta List Sessions (Amazon Bedrock) response. Each listed session carries a two-field object such as `{"id": "agent_011CZkYpogX7uDKUyvBTophP", "version": 1}`, and that object is the `agent` field. Nothing else about the agent is included, so reading the session's copy of the agent means retrieving the session. The identifier of the session itself is a separate string with the prefix `sesn_`, like `sesn_011CZkZAtmR3yMPDzynEDxu7`, stored in the top-level `id` of the item.